**Q: What accounts and permissions do I need before offering EFS on Google Cloud? Can I reuse our Marketplace org and live project?**

Neither one qualifies. To offer Enterprise Frontier Safeguards (EFS, in beta) to your end customers on Claude models on Google Cloud (Google managed), you need the following:

- **An Anthropic organization** on the Claude Console (platform.claude.com), created as a company. One created through Google Cloud Marketplace doesn't meet the requirement.
- **The Organization Admin role** in that Anthropic organization.
- **A Google Cloud project** in which you hold the Owner role. It must have no production traffic and be used only for end customers with EFS.

End customers are the customers your company serves Claude to from that project.